**How do I tell whether someone deleted a project?**

*I pull project records from the Claude Compliance API and want to flag the ones users have removed. Is there a status field for that?*

Look at `deleted_at` in the response from `GET /v1/compliance/apps/projects/{project_id}`. It holds a date-time string, such as `"2019-12-27T18:11:19.117Z"`, recording when an end user deleted the project. Otherwise it is null.

There is an exception to build into your logic. For projects where `is_coordinated` is true, meaning their conversations are remote sessions and not chats, `deleted_at` is always null. The field can only signal an end-user deletion for projects where `is_coordinated` is false.